After months of reviewing contracts with Anthropic's Commercial Counsel plugin, Dmitri finds that he always agrees when asked whether the document type was identified correctly. He would like to skip that question.

The `/commercial-legal:review` skill reads a setting called `confirm_routing`, kept under `## Review preferences` in `~/.claude/plugins/config/claude-for-legal/commercial-legal/CLAUDE.md`:

```markdown
## Review preferences

confirm_routing: true   # Set to false to skip routing confirmation and proceed automatically
```

The default is `true`, meaning confirmation is on, and a missing field is also treated as `true`, so deleting the line would not remove the question. Dmitri has to change the value to `false`, which the skill describes as something a user can do as trust builds. The plugin's cold-start interview should ask about this preference as well.